**`new Client()` and its missing `timeout:` and `maxRetries:` arguments**

The `Anthropic\Client` constructor in the Claude API PHP SDK accepts neither `timeout:` nor `maxRetries:` as an argument. Both settings are options inside `requestOptions:`. The constructor takes `requestOptions:`, and so do `create()` and the other methods for a single request.

```php
use Anthropic\Client;

$client = new Client(requestOptions: [
    'maxRetries' => 2,  // the default
]);
```

One caution applies: the SDK doesn't enforce the `'timeout'` option, so an effective limit is set on the HTTP client passed as `'transporter'`.